Gabriel automates reports for a logistics firm. He runs Claude Code from scripts, keeps his custom instructions in a file, and receives shipping specifications from carriers as PDF documents. He wants his instructions to replace the default ones and wants Claude Code to read the specifications.

Two releases of Claude Code, Anthropic's terminal coding tool, made this possible. Version 1.0.55 added the `--system-prompt-file` option, which overrides the system prompt in print mode, the mode started with `--print` or `-p`. The option was added for print mode, which matches Gabriel's scripted runs, and it overrides the system prompt with his file. Version 1.0.58 added support for reading PDFs, which covers the carrier documents. On version 1.0.58 or later, Gabriel has both features: `--system-prompt-file` for his instructions and PDF reading for the specifications.